**Odd one: on claude-sonnet-4-6 I added `{"type": "clear_thinking_20251015"}` just to switch the feature on, and now older reasoning seems to be dropped. Bug?**

That is the expected behavior of Claude API context editing (beta, header `context-management-2025-06-27`). Claude Sonnet 4.6 retains all prior thinking by default, but that per-model default only governs requests that don't include the `clear_thinking_20251015` strategy at all. Once the strategy appears in `edits` with no `keep` value, the API applies `{"type": "thinking_turns", "value": 1}`, and it does so on every model, including the ones whose own default keeps everything.

To get the earlier behavior back on Claude Sonnet 4.6, either remove the edit from the request or state the retention explicitly:

```python
context_management={"edits": [{"type": "clear_thinking_20251015", "keep": "all"}]}
```